**Reviewing a brand-new repository in the cloud**

A repository with only its first commit has no history to diff against, so reviewing it means reviewing every file in that commit. Claude Code does this from v2.1.277, within the normal diff size limits, and only in an interactive session where you approve it in the launch dialog. Both `claude -p` and the `claude ultrareview` subcommand turn the request down and send you to an interactive session. Untracked files also cause a refusal, with a prompt to `git add` the ones to include. This is the first-commit behavior of ultrareview (`/code-review ultra`, research preview).